**Query embedding in a RAG pipeline**

The query embedding is the numerical form of a user's question in a RAG (retrieval-augmented generation) pipeline with Claude. It is produced by the same embedding model that processed the document chunks, and it is normalized as they were, meaning scaled to a magnitude of 1.0. In Claude Academy's example, a question about the software engineering department is embedded as [0.1, 0.89] and normalized to [0.112, 0.993]. The vector database is then asked for the stored embedding closest to it.